`WhoId` and `WhatId` are the fields that link a Salesforce activity to other records. `WhoId` takes a Contact or Lead `Id`, and `WhatId` takes an Opportunity or Account `Id`. Either may stand alone, so deal-only and contact-only activities are both valid. The single constraint is that a Lead in `WhoId` requires an empty `WhatId`. An activity with neither field set is orphaned and invisible from the deal. When the deal cannot be resolved, the `crm-autopilot` skill in Anthropic's small-business plugin logs against the contact and says the deal is unset.